Mei runs large jobs in Claude Code in which agents spawn other agents, and a trace shows a failing file edit with no obvious owner. She wants to know which agent made the call and what launched it.

Four attributes on the `claude_code.tool` span in Claude Code's OpenTelemetry traces (beta) answer this. `agent_id` identifies the subagent or teammate that ran the tool, and it is absent when the main session ran it. `parent_agent_id` identifies the agent that spawned that one; it is absent for the main session and for agents spawned directly from it. `workflow.run_id`, prefixed `wf_`, identifies the Workflow tool run that spawned the agent and is absent for agents no workflow spawned. `workflow.name` gives that workflow's name, but a user-authored name is replaced with `custom` unless `OTEL_LOG_TOOL_DETAILS` is set. Mei needs that variable to see her own workflow names.